# Anatomy of a federation rule for an Azure managed identity

Workload Identity Federation on the Claude API lets a workload trade an external token for an Anthropic access token. For an Azure managed identity, Anthropic needs three resources: a federation issuer, a service account and a federation rule. The **Microsoft Entra** tile under **Connect workload** at `platform.claude.com/keys/workload-identity` creates all three, and the Admin API accepts the same values. The rule ties the other two together:

```json
{
  "name": "azure-inference-worker",
  "issuer_id": "fdis_...",
  "match": {
    "audience": "<APP_ID>",
    "claims": {
      "oid": "9f8e7d6c-1a2b-3c4d-5e6f-...",
      "tid": "<TENANT_ID>"
    }
  },
  "target": {
    "type": "service_account",
    "service_account_id": "svac_..."
  },
  "workspace_id": "wrkspc_...",
  "oauth_scope": "workspace:developer",
  "token_lifetime_seconds": 600
}
```

**References.** `issuer_id` points at the issuer record, `target` names the service account, and `workspace_id` names the workspace. The example sets `oauth_scope` to `workspace:developer`.

**`match.claims`.** `oid` holds the managed identity's object ID and `tid` holds the Microsoft Entra tenant ID. Keeping the `oid` match tight restricts which identities are able to exchange a token.

**`match.audience`.** With Entra v2.0 tokens, this is the client ID of the app registration that represents the Claude API audience, written as a bare GUID. The workload asks Azure for a token with the resource `api://<APP_ID>`, but that prefix does not belong in the rule. Decode a real token and copy its `aud` value exactly.

**`token_lifetime_seconds`.** The `600` applies to the Anthropic access token that the exchange hands back, which the Anthropic SDK refreshes for you. It places no limit on the Entra token. That limit is a different setting on a different resource: `max_jwt_lifetime_seconds` on the issuer decides how long-lived an incoming Entra token may be.